**The minimum JSON Schema support for an MCP client**

JSON Schema 2020-12 is the version that every Model Context Protocol (MCP) client is required to support at minimum. Validation also has to follow the dialect that applies to each schema: the one named in its `$schema` field, or 2020-12 if the field is absent. These two client obligations, both at MUST level, were laid down by SEP-1613 (created 2025-10-06). That proposal does not track later protocol revisions, which are in the current specification and its changelog.